Users of a travel-planning site stare at a spinner while an agent assembles their itinerary. The developer wants them to see progress as it happens and is considering a timer that asks for updates every few seconds.

Claude Managed Agents delivers this directly. A session, which is one run of an agent, streams events back to the client, and the primary way to receive its output in real time is a server-sent events (SSE) stream:

```
GET /v1/sessions/{id}/events/stream
```

The travel site's backend opens that stream for the session and forwards output to the page as events arrive. In the SDKs, the method is `sessions.events.stream()`, which is preferred over hand-rolled HTTP. The stream has no replay, so on every connect or reconnect the backend also fetches `GET /v1/sessions/{id}/events` and dedupes by event ID.